While retyping a command from a colleague's screen, a developer at a home-security installer drops a backslash and skips a decoding step. He is trying to see which certificate authority (CA) belongs to the Helm install of the company's Claude Enterprise MCP tunnel.

Both details are part of the CA fingerprint command. It selects the certificate with `-o jsonpath='{.data.ca\.crt}'`, where a backslash escapes the dot in `ca.crt`. The value then goes through `base64 -d` before `openssl x509` reads it:

```bash
kubectl -n mcp-tunnel get secret mcp-tunnel -o jsonpath='{.data.ca\.crt}' | base64 -d |
  openssl x509 -noout -fingerprint -sha256 | cut -d= -f2 | tr -d : | tr A-F a-f
```

Substitute your install name for `mcp-tunnel` if it differs. This applies on release 3.0.0 or later without your own server certificate. On an earlier release, ask your Anthropic account team for the fingerprint and revoke no certificate until then.